**When the fast mode toggle reads ON but responses arrive at standard speed**

A Claude Code user on the Anthropic API or a subscription plan may see `/fast` report **ON** while replies come back no quicker than usual. One cause is the selected model. On that provider, fast mode, the higher-priced low-latency configuration, isn't generally available for Opus 5.6, so a session where the user picked Opus 5.6 runs at standard speed regardless of the toggle. Running `/model claude-opus-5-5` moves the session to Opus 5.5 and brings fast mode back.